**Claude API, External Storage beta: what happens if my bucket's region isn't supported?**

The request is refused with HTTP status 400 and the error code `unsupported_region`. That code means the value of `provider_config.region` is not a region where External Storage is available. External Storage is the beta feature under `/v1/organizations/external_storage` that registers a bucket in the organization's own cloud account.

The details object has the type `BetaUnsupportedRegionErrorDetails`, and it carries only the code itself:

```
error_code: "unsupported_region"
```

So the place to look is the `provider_config.region` value that the request sent.